**Q: People keep telling me to "add an MCP server" to my AI app. What does that actually get me, and is it only a Claude Desktop thing?**

A Model Context Protocol (MCP) server extends what an AI application can do by giving it secure, controlled access to local resources and tools. With the Filesystem Server connected to Claude Desktop, for instance, Claude can work with files on your computer, asking your permission for each action.

MCP is not limited to Claude Desktop, which is one of many clients that support the protocol. The concepts you learn while connecting a local server in Claude Desktop apply broadly to other MCP-compatible clients, so the knowledge carries over if you use a different application.